**Q: At work, Claude Code refused my prompt and mentioned my organization's settings. A coworker got a different message about restarting. Are these related, and what do we do?**

They are. Three messages all mean Claude Code refused the request and didn't send your claude.ai login, and each has its own fix:

- `Your organization's settings need an update`: ask your administrator to fix the API key helper configuration.
- `Couldn't load your organization's settings`: check your connection and restart Claude Code. If the message returns after the restart, let your administrator know.
- `Restart Claude Code to finish signing in`: restart Claude Code.

Match the wording you saw to the list, since only the first one goes straight to an administrator.